**Q: AIOA at Mizuho: what is it, and who presents it?**

AIOA stands for AI Oriented Architecture. Tatsuto Fujii and Kentaro Someya cover it in the Mizuho Financial Group session at Code with Claude, where they walk through both the architecture and the agent platform that they built. The session description gives the purpose of the two as meeting "financial-grade governance and auditability." It places this work within a larger effort at Mizuho, which it describes as redesigning banking operations on the premise of AI and not merely using generative AI for efficiency.